**Q: Just added a plugin marketplace to our Claude org. Where do I find it, and where are its plugins?**

They show up in two places in **Organization settings**. In a Claude Team or Enterprise organization, a marketplace is a source of plugins, such as a synced GitHub or GitLab repository. A marketplace you add appears under **Marketplaces**, which is a tab or a page depending on your layout. That list shows each marketplace with its sync status and its number of items.

The plugins from that marketplace appear on the **Inventory** tab of **Plugins & skills**, or on the **Plugins** page. Go there to set each plugin's availability for members through **Default access** in its row menu.